Priya builds an internal tool where Claude helps marketing staff pick a layout for landing pages. When Claude asks "Grid or single column?", her users see only two words and a short description, and they keep asking what each choice would look like.

Her app runs on the TypeScript Claude Agent SDK, where Claude asks multiple-choice clarifying questions through the `AskUserQuestion` tool. The query option `toolConfig.askUserQuestion.previewFormat` adds a `preview` field to those options, so the app can draw a visual mockup next to each label.

The setting is unset by default. While it is unset, Claude generates no previews and the `preview` field is absent from the options, which is why Priya's cards had nothing to show. She turns it on in the query options:

```typescript
const options = {
  toolConfig: {
    askUserQuestion: { previewFormat: "html" }
  }
};
```

The other listed value is `"markdown"`.